The cache diagnostics feature of the Claude API, which has stable status, compares two consecutive requests when a prompt cache miss is unexpected. Its result points to the part of the prompt prefix (the beginning of the request) where the requests stopped matching: the model, the system prompt, the tools, or the message history. You supply the `id` of the previous response, the API runs the comparison, and you can correct the actual cause of the miss without guessing at it.